**A hackathon team that can't set up its own space**

Four engineers at a bike-sharing company want to build a trip-suggestion feature during an internal hackathon, with their Claude API usage kept apart from the main app. All four hold the organization developer role on Claude Platform, and none of them can create the separate area.

That area is a workspace, which separates projects, environments, or teams while billing stays centralized. Creating one is reserved for organization admins. The team needs an admin for two steps: creating the workspace on the Workspaces page of the Claude Console (`platform.claude.com/settings/workspaces`), and then adding each engineer to it. The second step is easy to forget. Organization users and organization developers don't get access to a new workspace on their own and must be added by an admin, whereas organization admins automatically receive Workspace Admin access everywhere.